**First-match policy selection and developers in two team groups**

First-match selection is Claude apps gateway's default way of picking a policy from `managed.policies` in `gateway.yaml`. Consider a developer who is in `team-platform` and `team-data` but in no group created for the pair. With `team-platform` listed above `team-data`, the developer receives only the `team-platform` policy. Its `availableModels` contains just `platform-claude-opus-4-8`, so the data team's id, `data-claude-opus-4-8`, is unavailable to them.